Three sessions that a developer expected to see flagged are missing from the results. Her company builds a translation platform on self-hosted Claude Managed Agents and turned on risk detection yesterday. One session dates from six weeks ago, one belongs to a newly added glossary agent, and one is an enormous book-length job.

Each gap matches a boundary of a risk detection check. A check looks back 28 days, so the six-week-old session is out of range. It covers only the agents that were selected for risk detection, and selecting agents is an `admin` action, so an administrator has to add the glossary agent. Checks also skip very large sessions, which can explain the book-length job.

One more limit applies when planning wider coverage: spend is limited to $2,000 USD a day at list prices.